**Can I slip another message in between Claude's tool call and my result?**

*My app likes to record a little "working on it" message in the history while the tool runs. Is that a problem?*

It is if that message lands in the history you send to the Claude API. The `user` message carrying `tool_result` blocks has to directly follow the `assistant` message carrying the matching `tool_use` blocks, with no message of any kind separating them. Async tools, where you answer a slow call before it finishes, adjust the rule: only the first `tool_result` block for a call must come right away, and subsequent blocks for that call belong in later messages.